Connection attempts to `1.1.1.1` keep appearing whenever a library-catalog agent gets a fresh sandbox. The cluster's operator had restricted those pods to a short list of hosts and suspects that the agent is misbehaving.

Those attempts match the startup checks of self-hosted Claude Managed Agents on Kubernetes. A sandbox tests addresses that should be blocked and doesn't start if it can connect to one. When `egress.mode` is `closed` or `gateway`, the internet test and the cluster DNS test look like this:

| Destination | Modes | Addresses | TCP ports |
| --- | --- | --- | --- |
| Internet | `closed`, `gateway` | `1.1.1.1`, `2606:4700:4700::1111` | 53, 80, 443 |
| Cluster DNS | `closed` only | The servers in the pod's `/etc/resolv.conf` | 53 |

The catalog agent uses `gateway`, so its sandboxes run the internet test and skip the `/etc/resolv.conf` test. Opening these addresses would make the check fail. Both modes also test node and cloud DNS addresses on port 53.